An application that expects pictures back from its model needs to check output types first. Here images go in only: the model accepts them alongside text and always answers in text. A response can run to 128K tokens on the synchronous Messages API, and the context window holds 1M tokens. This profile describes Claude Mythos 5.1, Anthropic's model for organizations verified through its verification programs, called on the Claude API as `claude-mythos-5-1`.